Putting an IP address first in a web tool's `allowed_domains` list makes a Claude Managed Agents request fail with a message like `allowed_domains.0: IP addresses are not supported...`. The prefix gives the list's name, and the `0` is the entry's position counted from zero. Domain list violations for `web_search` and `web_fetch` are caught when an agent is created or updated, and when a session create or update request includes `tools`. The response is status 400 with error type `invalid_request_error`.